Millions of businesses around the world, from people opening a first store to enterprise brands, run their commerce on one platform that supports online stores, brick-and-mortar locations and everything in between. It gives them a way to start a business, operate it and grow it. That platform is Shopify, which Anthropic profiled in a customer case study about Shopify's use of Claude.